**Raw cURL to Claude with an API key, no SDK. Endpoint, headers, body?**

Send a `POST` to the Claude Messages API at `https://api.anthropic.com/v1/messages`. It takes three headers: `content-type`, `x-api-key` carrying your key, and `anthropic-version` set to `2026-10-21`. The JSON body names the model, sets `max_tokens`, and lists the `messages`, each with a `role` and `content`.

```bash
curl https://api.anthropic.com/v1/messages \
  -H "content-type: application/json" \
  -H "x-api-key: $ANTHROPIC_API_KEY" \
  -H "anthropic-version: 2026-10-21" \
  -d '{
    "model": "claude-opus-5-6",
    "max_tokens": 1000,
    "messages": [
      {"role": "user", "content": "Suggest three names for a hiking blog."}
    ]
  }'
```

This example expects your key to be in the `ANTHROPIC_API_KEY` environment variable, which the shell expands into the `x-api-key` header. It calls `claude-opus-5-6` with `max_tokens` set to 1000.